**Q: For a tiered activity, does the k12-lesson-differentiation science plan give each group its own labeled paragraph?**

It does not. The science teacher plan template in Anthropic's `k12-lesson-differentiation` skill says a tiered activity phase uses one `table` block, "never three labeled paragraph stacks." The phase opens with a single "ALL STUDENTS" sentence describing the shared setup: same phenomenon, same materials. The table follows, with columns for Below (Group A), At (Group B) and Above (Group C). Its first row, "Students do", allows at most 25 words per cell, written in fragments, and covers the task path and scaffolds in play, plus the extension prompt in the Above cell. The second row, "Worksheet tasks", allows at most 40 words per cell.